**One set of permission options for every kind of Managed Agents tool**

Always allow, always ask, and auto: these are the three permission choices for a tool on a Managed Agents agent, a beta feature of the Claude API enabled by sending `managed-agents-2026-04-01` in `anthropic-beta`. The choices do not vary with the tool's origin. An agent toolset tool such as `bash`, a tool from an MCP (Model Context Protocol) server and a custom tool draw on identical options. In the object that `POST /v1/agents` returns, they are typed `BetaManagedAgentsAutoPolicy`, `BetaManagedAgentsAlwaysAskPolicy` and `BetaManagedAgentsAlwaysAllowPolicy`, and they appear under `permission_policy`.